**My config generator emits `"path_prefixes": null`. Does that switch a Claude Tag credential off?**

No, it does the opposite. The Claude Tag API (beta, Claude Enterprise organizations only) stores JSON `null` as an empty list, and an empty `path_prefixes` list matches every path on the hosts in `allowed_hosts`.

A credential that you add through the API applies when Claude's request matches both its hosts and its path prefixes. The request must use HTTPS on port 443, and the HTTP method can be anything. With the path list empty, an HTTPS request to a listed host on port 443 passes the path check whether it reads or deletes data. To narrow the credential, have your generator send real prefixes, such as `["/v1/data/"]`.